**Review comments on a launch plan for Claude Models on Google Cloud (Anthropic managed)**

The plan under review describes a Messages API service on Claude Models on Google Cloud (Anthropic managed). The team has a rule that every beta dependency must be marked. Four of the plan's statements needed comments.

**Plan: "Refusal handling and fallback have no beta parts."**
Only half of this holds. Classifier refusals and streaming refusals are available without a beta label. Client-side fallback, server-side fallback and fallback credit are each in beta, so mark them. The same goes for Enterprise Frontier Safeguards, its customer traffic variant and the Safety Cases API.

**Plan: "Tracing isn't offered here."**
It is. OpenTelemetry is supported with both API tracing and SDK tracing, and SDK middleware is available as well.

**Plan: "We set effort, and we vary it per message."**
Effort itself needs no flag, but per-message effort is beta. Among thinking features, adaptive, extended, interleaved and preserved thinking and turning off thinking are unlabeled. Progress updates and thinking titles are beta, and so are task budgets.

**Plan: "Prompt caching lasts 1 hour by default."**
The default duration is 5 minutes, and 1 hour is the other supported duration. Please also state whether the service uses automatic caching or explicit cache breakpoints, since both are offered. Cache diagnostics is available too.

**General comment.** The plan names no model. Look at the **Availability** section of each feature's page to learn which models support it. One appendix item isn't listed as either supported or unsupported on this offering, and the Anthropic account representative is the person to ask about that.